**Preserved thinking compares what the client sent**

The preserved-thinking check takes the conversation as the client sent it as its basis for comparison. Consequently, two server-side Claude API features, threshold compaction and context editing, never count as edits. Compaction performed by the client is different: it rewrites earlier turns before the request goes out, so the `thinking` blocks after the change become invalid. This applies to models with preserved thinking, for example Claude Mythos 5.2 and Sonnet 5.5.